A startup builds a recipe app and a meal-planning chatbot on the Claude API, both under one Claude Console organization. The founder wants to know what each product costs and has heard that companies can label claude.ai projects with cost codes and get totals per code.

That labeling feature is project tags, currently in beta, and it is for Claude Enterprise organizations. There, a tag such as `cost_code` set to `CC-4410` goes on a claude.ai project, and reports group usage and cost by it. The startup has a Claude Console organization, so it takes a different route: break down cost by workspace with the Usage and Cost Analytics API. The type of organization settles the choice. Claude Enterprise organizations classify spend with project tags, while Claude Console organizations get their cost breakdown by workspace.